An IT lead reviewing an assistant's workflow asks why it would refuse to gather certain files at all. A final check at the send step seems to him to offer the same protection with less friction.

The `supplier-quote-request` skill in the Claude for Manufacturing plugin deliberately places its restricted-data stop earlier. For ITAR, EAR, export-controlled or otherwise restricted technical data, it blocks before assembly of the outbound package rather than before sending. The skill explains the ordering this way: "once restricted geometry is collated into a package that is one click from an email, the control has already been weakened." Its instruction to Claude is to stop at the point of gathering. Claude is then to report the finding as blocking, name what was found and where, and state the question that needs answering.